**Q: If Blast Radius holds an `rm -rf` and I wander off to lunch, it just waits for me indefinitely, doesn't it?**

No, the wait has a limit. Blast Radius is the Claude Code mod that holds a risky shell command until you pick Proceed or Cancel, and if nobody answers within 10 minutes, it refuses the command. After a long lunch you would come back to a command that never ran.

Interrupting has the same result. If you press Esc to interrupt the turn while a command is held, Blast Radius refuses that command. So neither the 10-minute timeout nor an Esc interruption lets the held command go through.